Before her team connects an AI agent to the company's data catalog, a platform engineer named Keiko is asked to write down exactly which operations the connector offers. She needs the names as they are spelled, so her inventory is accurate.

For the Informatica Catalog Discovery MCP server, the list is short. Its page in the Claude marketplace shows two tools:

```
get_asset_details
search_assets
```

These are the tools of a server that lets AI agents discover and explore enterprise data assets in Cloud Data Governance and Catalog (CDGC). The listing says that the server allows agents to search the catalog and retrieve asset metadata. Keiko records `get_asset_details` and `search_assets`, and adds the marketplace page's caveat that Anthropic does not control which tools developers make available and cannot verify that they won't change.